Three use cases define the self-hosted sandbox in Claude Managed Agents (beta), the option where tools run on your infrastructure. The first is work on data that can't leave your network. The second is access to internal services that aren't publicly routable. The third is operating under your organization's own compliance and audit controls, on hosts you configure, log, and audit. One limit applies to all three: whatever a tool returns to the model still arrives at the Managed Agents service that Anthropic operates.